**Q: I've set limits on Opus 5.5 for our Claude Enterprise members. Those stay in force if I enable Auto, don't they?**

Not for members who have Auto. Turning on Auto, the model router released in beta for Claude Enterprise on December 14, 2026, overrides any model and effort limits you have set for Claude Haiku 5.5, Sonnet 5.5 and Opus 5.5 in the unified Claude experience, which brings chat and Cowork together. Members with Auto can therefore use all three models. Your limits for other models, including Fable, do not change. Auto is opt-in only, and it can be enabled for the whole organization or for custom roles.